MCP allow rules in Claude Code, Anthropic's agentic coding tool, reach only the server they name as of version 2.1.299. A rule written as `mcp__a` no longer allows a server named `a__b` or one named `a_`. The form to write uses the server's whole normalized name:

```
mcp__<server>__*
```

The same release applied this matching to the `tools:` list of an agent, which now takes only the tools of the MCP server it names. When a server's name itself contains `__`, it is listed as `mcp__<whole name>__*`.